**What "covered" means for a Claude surface**

In Access Transparency, coverage has a narrow definition. A surface, meaning a product or platform through which content reaches Claude, is covered if human access by Anthropic personnel to content from that surface generates `anthropic_access` events in the Compliance API Activity Feed. The covered list has four entries, which form two pairs.

The first pair reaches Anthropic directly. The Claude API (`api.anthropic.com`) is covered for prompts, completions, and data directly embedded in the inputs. Claude Code using an API key is covered because its traffic is treated as Claude API traffic. The hostname alone does not settle the question, however: the Message Batches API and the Files API are served from `api.anthropic.com` and are not covered, which mirrors their status under zero data retention (ZDR).

The second pair runs through a cloud provider. It consists of Claude Platform on AWS and Claude Models on Google Cloud (Anthropic managed). For the latter, events are generated within the Compliance API and read with Google Cloud credentials. The operator decides the outcome on Google Cloud, since the sibling offering, Claude Models on Google Cloud (Google managed), is partner-operated and not covered.

Being an Anthropic product is not sufficient for coverage. The Playground in the Claude Console, Claude for Work, and Claude for Enterprise seats on claude.ai produce no `anthropic_access` events when their content is viewed. Claude Free, Pro, Max and Ultra are consumer plans and are not eligible for the feature.

The absence of events is therefore informative only about content from the four covered surfaces, within an organization or workspace where Access Transparency is enabled.